One role can define Claude Managed Agents agents while another runs sessions, because Claude Platform on AWS checks different AWS IAM actions for each job. The defining role calls `POST /v1/agents`, edits with `POST /v1/agents/{id}` and reviews versions with `GET /v1/agents/{id}/versions`, so it needs `CreateAgent`, `UpdateAgent` and `GetAgent`. The session role calls `POST /v1/sessions` and later `POST /v1/sessions/{id}`, which map to `CreateSession` and `UpdateSession`. All five carry the `aws-external-anthropic` prefix.